**Q: Borderline lead, could go in either of two categories. What's the tiebreaker in the speed-to-lead skill of Anthropic's Small Business plugin?**

Claude is told to take the more attentive bucket. The skill sorts inquiries into four buckets (Hot, Qualified, Unclear and Out of scope), and its rule for close calls rests on the unequal cost of the two possible errors. Treating a qualified lead as hot costs the owner one glance. Treating a hot lead as qualified can cost the job. So an inquiry that sits between Hot, which is routed to a human now, and Qualified, which gets a reply and a booking, is sorted as Hot.